Opus 4.7 and Opus 4.8 no longer offer fast mode, the mode requested with `speed: "fast"` in a Managed Agents (beta) `model` object. Fast mode has been removed for both models, and sending that value with either one returns an error. Within Managed Agents, the setting works on Claude Opus 5.5 (Claude API and Claude Models on Google Cloud (Anthropic managed)) and on Claude Opus 5 (Claude API only).

```python
# Accepted: fast mode on Claude Opus 5.5
model={"id": "claude-opus-5-5", "speed": "fast"}
```